`rubric` on the Claude Managed Agents (beta) `user.define_outcome` event accepts two shapes, told apart by `type`. With `"text"`, the markdown scoring criteria go inline in `content`. With `"file"`, `file_id` points to a rubric uploaded through the Files API, which allows reuse across sessions. In this Python fragment, `RUBRIC` is a markdown string and `rubric` is the object returned by the upload:

```python
{
    "type": "user.define_outcome",
    "description": "Build a DCF model for Costco in .xlsx",
    "rubric": {"type": "text", "content": RUBRIC},
    # or: "rubric": {"type": "file", "file_id": rubric.id},
}
```